**Q: What is Claude Duet, in a sentence or two? I saw the name and have no idea if it's a chatbot or something else.**

Claude Duet is a proactive agent from Anthropic, currently offered as a research preview. You hand work off to it by sending it messages. It accepts tasks of all sizes and continues working on them while you are away. When a step matters enough to need your sign-off, it waits for your ok before going ahead. "Proactive" means it also brings things to you: it is meant to understand what needs your attention, in addition to carrying out the tasks you send.